Three font colors separate the kinds of cell content in an Excel data pack. A link to another sheet is green (RGB 0,128,0), any formula or calculation is black (RGB 0,0,0), and every hardcoded input, for instance historical data or an assumption, is blue (RGB 0,0,255). Blue is not to be used for normal text. The colors come from the xlsx skill, and they are mandatory under datapack-builder, the data pack skill in Anthropic's Investment Banking plugin.